**Q: Our managers want to use Claude's smart reports to see who on their team is slacking with AI and factor it into reviews. Is that a good use?**

No, that isn't what the feature is for. Smart reports, a Claude Enterprise feature, show how your organization uses Claude, and their purpose is to help you understand adoption and plan your investment in Claude. They aren't designed for evaluating individual performance or making employment decisions, and they should not be used for either. A question such as "how widely has the organization adopted Claude, and how should we plan our investment?" fits the feature. Ranking employees for a performance review, or deciding who gets promoted or let go, falls outside it.